**Online validation of Anthropic's analytics agent**

Anthropic automates most of its business analytics queries through Claude. Offline evals, which are simple question and answer pairs, show whether the agent has critical gaps, but they do not measure how it performs online. In the June 3, 2026 article "How Anthropic enables self-service data analytics with Claude," members of the Data Science and Data Engineering team described the online validation steps they take as well.

One step applies to a potential final answer. Adversarial review uses a Claude skill that aggressively challenges all the assumptions underlying that answer. The team reported that it raised accuracy by 6% within their eval set, while consuming 32% more tokens and adding 72% to latency.

A second step travels with the answer. Every response carries a provenance footer that names the source tier it came from (semantic layer › curated reference › raw table), the freshness of the underlying data, and the owner of the data model. The team says the footer does not make an answer more correct; it helps the consumer judge how much to trust it.

Data quality checks address a different problem. An agent can pick the right field and use it appropriately while the data itself is incorrect, so the team regards basic checks that the field is up-to-date, complete and free of anomalies as generally good hygiene.

Two further steps watch production. Passive monitoring continuously tracks the share of agent queries resolved through the semantic layer and the share of responses using correction language, and both feed a dashboard reviewed weekly beside the offline pass rate. Active correction harvesting then acts on that language: a scheduled agent scans stakeholder channels every few hours, drafts a one-line fix to the relevant reference doc, and opens a PR tagged to the domain owner. Those corrections also feed the offline eval set.